# How to run Claude Code with an LLM gateway alias

A gateway alias such as `my-proxy-model` is a model ID that Claude Code doesn't recognize. These steps cover the two messages it can trigger.

1. **Collect the unrecognized IDs.** Claude Code writes a `[claude-code:unrecognized_model]` line once per model ID in each process. A second unknown ID, used by a subagent or by background functionality, gets a line of its own.

2. **Rule out mistakes.** Fix a misspelled ID in whichever model setting or alias variable contains it. If the line's `query_source` field begins with `agent:`, the fix belongs where that subagent's model is set. If the ID is a model newer than your installed version, run `claude update`.

3. **Map the intended alias.** In your settings file, use a full Anthropic model ID as the key, not a family alias like `opus`:

   ```json
   {
     "modelOverrides": {
       "claude-opus-4-6": "my-proxy-model"
     }
   }
   ```

   Claude Code then treats the alias as `claude-opus-4-6` and no longer writes the line.

4. **Review the window variables if you use `CLAUDE_CODE_DISABLE_1M_CONTEXT=1`.** That variable normally has auto-compaction keep sessions on 1M-context models within 200K. Models recognized as natively 1M are capped automatically, while unrecognized IDs compact at the window Claude Code assumes. For an unrecognized ID, setting `CLAUDE_CODE_DISABLE_UNKNOWN_MODEL_WINDOW_ENFORCEMENT=1`, or pushing the assumed window beyond 200K with `CLAUDE_CODE_MAX_CONTEXT_TOKENS`, defeats the cap. Claude Code then warns that the 200K limit isn't enforced and adds `or update to a Claude Code version that recognizes <model>`. A version that recognizes the ID as a 1M-context model enforces the limit with no extra configuration.